An operations director at a small company wants to decline a renewal but has not spoken to a lawyer, doesn't have one lined up, and isn't sure what to bring to the conversation.

For a Non-lawyer user who hasn't consulted an attorney, the renewal-tracker skill in the commercial-legal plugin of Anthropic's claude-for-legal repository has Claude generate a one-page brief, because the step has legal consequences. It covers the counterparty, current term end and cancel-by date, renewal price mechanism, what happens if nothing is done, alternative vendors, and three things to ask the attorney before the window closes.

To find a legal professional, the skill points him to his professional regulator for a referral service: the state bar in the US, the SRA or Bar Standards Board in England & Wales, the Law Society in Scotland, Northern Ireland, Ireland, Canada or Australia, or his jurisdiction's equivalent.